**How do I read the retention periods in the Compliance API's org settings, and what if a data type isn't there?**

`GET /v1/compliance/organizations/{organization_id}/settings` returns `data_retention_periods` (type `data_retention`), a map keyed by data type. Each entry is either `fixed`, with a `duration` and a `timescale` of `day` or `month` counted from each item's last activity, or `indefinite`, meaning data is kept with no time limit.

```json
{
  "type": "data_retention",
  "name": "data_retention_periods",
  "value": {"all": {"type": "fixed", "duration": 6, "timescale": "month"}}
}
```

The key `all` covers every data type, and when it's present no other key appears. A missing key means no administrator-configured, organization-level period is in force for that type. That isn't the same as `indefinite`, because Anthropic's service defaults may still apply.